An admin who wants a larger effect on Claude Enterprise spend than most cap changes deliver can start from one observation: most members leave the model picker alone. Most usage therefore runs on the preset configuration, and the costliest one is the most capable model at high effort. The two settings to change are the model default, which can be a mid-range model for the whole organization or for a role, and the effort cap on a role's routine work.